Faster routine work and "more capacity for advisory" are the outcomes that one Claude marketplace listing promises to accounting and bookkeeping firms. The stated means is making both the QuickBooks client books and the firm permissions available inside Claude. These benefits are the listing's own claim, and the product making it is the Intuit Accountant Suite connector.